Tamsin runs a two-person web agency and types the same request into Claude Code several times a day: look over this code and point out anything wrong. She wants a shortcut and doesn't want to learn a configuration language first.

A Claude Code slash command covers this. It is a Markdown file holding a prompt, with optional YAML frontmatter (a settings block between `---` lines) at the top. The command-development skill in Anthropic's plugin-dev toolkit, in the anthropics/claude-plugins-official repository, shows the simplest pattern:

```markdown
---
description: Review code for issues
---

Review this code for quality and potential bugs.
```

The frontmatter has a single field, `description`, the brief text used for `/help`. The body is one sentence of prompt. Tamsin can save the file in `.claude/commands/` so her partner gets it too, or in `~/.claude/commands/` for her own use.